Halfway through paging, a newsroom's sync script moves its time filter forward to "save work," and it discards any record slightly older than the time it asked for. The script collects recently active Claude Enterprise cloud sessions.

Neither habit suits the Compliance API remote session list (`GET /v1/compliance/apps/sessions/remote`). When polling with `order_by=updated_at`, keep the parameters identical on every page. Pass each response's `next_page` value back as `page`, and stop only when `next_page` is `null`. The list keeps up with new activity and finishes once it reaches the present.

Two kinds of result are normal. Sessions last active shortly before the `updated_at.gte` or `updated_at.gt` time can be included. A session can also show up repeatedly, across overlapping runs or inside a single run when it is active during that run. Deduplicate on `id` and keep the latest entry.